**A `403` from a team's upstream in the Claude apps gateway**

A `403` that denies the requested model, when it is one of the responses that trigger failover, does not end the request at a team's upstream. The Claude apps gateway moves on to the next upstream that is open to that team's developers and that serves the model. A team's upstream here means an inference destination limited by a `groups` list of identity provider groups, a feature that requires Claude Code v2.1.314 or later on every gateway replica.